**When no buffered event comes, and when no preview start was seen**

Normally a buffered event retires the growing message snapshot that a Claude Managed Agents client builds from previews. An errored model request never emits that buffered event, so something else has to clear the snapshot, and the terminal `span.model_request_end` does it. The opposite gap occurs when a client joins partway through generation: deltas for a preview it never saw open are discarded, and the full message arrives in the buffered event. Both rules are part of the client in Anthropic's road trip planner quickstart.